Leila hosts a community theatre's website on a modest server and worries that automated visitors could slow it down while people are booking tickets. She wants to know how Anthropic approaches the pace of its crawling.

Among the principles Anthropic gives for collecting web data is that its crawling should not be intrusive or disruptive. It aims for minimal disruption in two ways: by being thoughtful about how quickly it crawls the same domains, and by respecting Crawl-delay where appropriate. Crawl-delay is a non-standard extension to robots.txt that limits crawling activity, and Anthropic supports it. Leila can state her preference for ClaudeBot, the robot that collects content for possible model training, like this:

```
User-agent: ClaudeBot
Crawl-delay: 1
```

If she believes an Anthropic bot is malfunctioning, she can email Anthropic from an address that includes the theatre's domain.